**The `user.message` event**

A `user.message` event carries the task to a Claude Managed Agents session, the running agent instance inside an environment. The application sends it after the session has been created, using `client.beta.sessions.events.send` in the Python SDK. Its `content` holds the prompt as a text block, and the agent starts working immediately.

```python
client.beta.sessions.events.send(
    session.id,
    events=[
        {"type": "user.message", "content": [{"type": "text", "text": prompt}]},
    ],
)
```